**Simplest option seems to be one company-wide cap in Claude Enterprise. Any downside?**

The downside is that it stops everyone at once. The org-level spend limit is a hard ceiling across all users and all surfaces, so reaching it affects the entire organization simultaneously, which can be disruptive.

The setting is available, but use it carefully. Most admins find they get better outcomes with less operational risk by managing consumption at the group and user level. A group spend limit gives each member of a group the same per-user monthly limit, and individual limits cover people with unusual needs. If you also set an org-wide limit, it remains the hard ceiling above those.